**Q: I'm starting a Unity project with Zoom's Video SDK. How many environment variables does the Zoom Plugin say I need, and are all of them mandatory?**

The Zoom Plugin, a partner-built Claude plugin in the GitHub repository anthropics/knowledge-work-plugins, lists five environment variables in the table of its Video SDK Unity reference. Only three are marked as required: `ZOOM_VIDEO_SDK_KEY`, `ZOOM_VIDEO_SDK_SECRET` (server only) and `VIDEO_SDK_TOKEN_ENDPOINT`.

The other two, `VIDEO_SDK_SESSION_NAME` and `VIDEO_SDK_USER_NAME`, are marked "Runtime". Their values come from the game or app itself: the session name is generated by the game or app workflow, and the user name is taken from the game or app profile identity.